Ingrid, the operations lead at a small architecture firm, is tidying up. Last month she archived the service account behind an old document-summary tool. Now she wants to switch its role in the design workspace to `workspace_user` so that her records look consistent, but the request is rejected even though the workspace is still active.

The cause is the state of the account. The Claude API's Update Service Account Workspace Member endpoint, part of the beta organization API, changes a service account's role in a workspace through `POST /v1/organizations/workspaces/{workspace_id}/service_accounts/{service_account_id}`. Archived service accounts cannot be updated with it, and such requests are rejected. This rule is separate from the one about archived workspaces, which return HTTP 400. Ingrid removes the archived account from her cleanup list and updates only the service accounts that have not been archived.